Model switching within a Claude API conversation carries no guarantee that earlier reasoning survives. That reasoning lives in thinking blocks, the response parts produced when Claude thinks before answering. Some switches keep it and others do not, because the API drops every thinking block that the model handling the request can't read. A dropped block is not billed, but its reasoning is not available to that model.